**Deploying the rule in the right places**

Victor, an IT administrator at a logistics firm, delivers Claude Code policy through server-managed settings. He wants the Claude desktop app to stop running Code sessions on staff laptops and isn't sure whether one copy of the rule is enough.

The key is `disableDesktopLocalSessions`, a managed-scope setting that requires Claude Desktop v1.37937.0 or later. It takes the JSON Boolean `true`, as in `managed-settings.json`:

```json
{
  "disableDesktopLocalSessions": true
}
```

Because Victor delivers server-managed settings, he should set it there and on each computer. If the two places disagree, `false` in one doesn't guarantee local sessions, because `true` in the other place can turn them off. An organization that doesn't deliver server-managed settings is in a different position: the desktop app reads the key from one managed source by default.